More than 5,000 companies, worth over $800B combined, had come out of one startup accelerator between 2005 and late 2025, with Airbnb, Stripe and DoorDash among them. Those figures describe Y Combinator, and Anthropic cited them in an article dated November 17, 2025 about how three YC startups (HumanLayer, Ambral and Vulcan Technologies) built their companies with Claude Code.